**Organization settings > Connectors and Claude's GitHub integration**

**Organization settings > Connectors**, at https://claude.ai/admin-settings/connectors, is where GitHub gets turned on for an organization on a Claude Team or Enterprise plan. It matters when the GitHub integration's page doesn't open for a user or doesn't let the user connect. In either case, the user should ask someone who manages the organization's settings to turn GitHub on there, because accounts on these plans can connect only while it's on.